**Cache breakpoints in the Claude API**

A cache breakpoint tells the Claude API where a reusable prompt prefix ends. It is written as a `cache_control` field, and it has two forms that differ in TTL, the time an entry lives:

```json
"cache_control": {"type": "ephemeral"}              // 5-minute TTL (default)
"cache_control": {"type": "ephemeral", "ttl": "1h"} // 1-hour TTL
```

Omitting `ttl` selects five minutes. Adding `"ttl": "1h"` selects one hour.

The field can be attached to any content block. That covers tool definitions, system text blocks, and the blocks inside messages: `text`, `image`, `tool_use`, `tool_result` and `document`. Because the prompt renders as tools, then system, then messages, a marker on the final system block covers the tools and the system prompt together:

```json
"system": [
  {"type": "text", "text": "<large shared prompt>", "cache_control": {"type": "ephemeral"}}
]
```

One request may carry no more than 4 breakpoints. The limit is per request, so markers on tools, system blocks and message blocks all count toward the same four.

Developers who do not need to choose positions can skip block-level markers. A top-level `cache_control` argument on `messages.create()` puts the breakpoint on the last cacheable block automatically. This is the simplest option, and explicit markers are for cases that call for fine-grained placement, such as a shared preamble followed by a question that changes.

A marker requests caching but does not guarantee it. Every model has a minimum cacheable prefix length, and the figure depends on the model: for example, 512 tokens on Claude Opus 5 and 4096 on Opus 4.6. When the prefix falls short, the request succeeds with no error and nothing is stored. The sign of this is `cache_creation_input_tokens: 0` in the response.